A school district's website maintainer trusts the server to judge most of an agent's file edits, but wants to see every shell command before it runs.

Claude Managed Agents supports this mix within `agent_toolset_20260401`, the prebuilt toolset. The `default_config` sets a permission policy for all tools, and an entry in `configs` overrides it for one tool. Here the default is `auto`, where the server evaluates each call and runs, denies or pauses it, while `bash` gets `always_ask`, which waits for a `user.tool_confirmation` event:

```json
{
  "type": "agent_toolset_20260401",
  "default_config": {
    "enabled": true,
    "permission_policy": { "type": "auto" }
  },
  "configs": [
    { "name": "bash", "permission_policy": { "type": "always_ask" } },
    { "name": "web_fetch", "enabled": false },
    { "name": "web_search", "enabled": false }
  ]
}
```

Shell calls now wait for approval, the two web tools are off, and `read`, `write`, `edit`, `glob` and `grep` use `auto`.